# Shadowing session: a new admin's first customer bucket

Ingrid is teaching Kofi to connect a bucket held by one of their customers under Enterprise Frontier Safeguards (EFS) on Claude Platform. They are using the Claude Console.

**Kofi:** Can anyone on our team do this?

**Ingrid:** It takes the Organization Admin role, and our organization needs access to EFS. If we were also registering this customer's key, we'd need access to customer-managed keys too.

**Kofi:** Where do I begin?

**Ingrid:** Open the Data retention page and make sure **Organization** is selected at the top. Under **Storage destinations**, follow **Connect storage**.

**Kofi:** This is the dialog we used for our own storage.

**Ingrid:** Same dialog, with two additions. First, select **Use this storage destination exclusively for one of your customers** and pick their user profile. Do it now, because the profile can't be added later, and without it other customers' data can end up in the bucket. Second, when you reach **Create in AWS**, give the customer what that step shows. For Google Cloud Storage the step is called **Create in Google Cloud**.

**Kofi:** Suppose the checkbox isn't there?

**Ingrid:** Cancel. Register the bucket with the Admin API instead, using `POST /v1/organizations/external_storage`.

**Kofi:** The customer won't run anything until tomorrow. If I close this, is the work lost?

**Ingrid:** Once they confirm, click **Finish setup** beside the bucket, then **Test setup**. With Cloud Storage you'd wait 10 minutes after their confirmation.

**Kofi:** Could I select the bucket for their workspace today to save time?

**Ingrid:** The Console won't allow it. The bucket becomes selectable for a workspace only after the test passes.